**A colleague told me we could buy Priority Tier capacity for the Claude API before our launch. Where do I sign up?**

That advice is out of date. Service tiers on the Claude API are legacy, and Anthropic no longer sells Priority Tier capacity commitments, which gave an organization's requests priority over other traffic.

An organization that already has a commitment can keep using Priority Tier through the end date of its contract. One that doesn't have a commitment can't get Priority Tier, and its requests run on the standard tier, which is the default.

If your launch needs guaranteed capacity, contact Anthropic sales at https://claude.com/contact-sales.